How much did the organization use, and what did it cost? On Claude Platform's legacy reporting interface for Claude Console organizations, each question has its own path. The cost question goes to `/v1/organizations/cost_report`, while the usage question goes to `/v1/organizations/usage_report/messages`. A caller must present Admin API credentials to either one, since both are Admin API endpoints. Together the pair is known as the Usage and Cost API (legacy).